If code in a Claude Managed Agents (beta) cloud sandbox can contact nearly any internet host without the developer having listed it, the environment is using `unrestricted` networking. The one exception in that mode is a general safety blocklist. Developers should not read the blocklist as a set of approved destinations: every site outside it remains reachable, and the agent's actions on those sites are not constrained by it.